**Files API ID to document block, Java. Do I wrap the ID in a source object and call `.source(...)` like with base64 PDFs?**

There is a shortcut on the builder, so no separate source object is needed. In the Claude Java SDK, `DocumentBlockParam.builder()` has a `.fileSource(id)` method that references a document stored in the Files API by its ID:

```java
DocumentBlockParam doc = DocumentBlockParam.builder()
    .fileSource(id)
    .build();
```

The `.source(...)` call is the one you use with `Base64PdfSource` for base64 data or `UrlPdfSource` for a URL. From here, a file-backed document block travels like any other. Wrap it as a content block and add it to the user message on `MessageCreateParams.builder()`:

```java
.addUserMessageOfContentBlockParams(List.of(
    ContentBlockParam.ofDocument(doc),
    ContentBlockParam.ofText(TextBlockParam.builder().text("Summarize this").build())))
```